`~~user feedback` is the placeholder that the design plugin in Anthropic's knowledge-work-plugins repository uses for whichever user feedback tool has been connected. The included MCP server for this connector category, that is, the connector the plugin supplies, is Intercom. CONNECTORS.md, the plugin's file on connectors, lists four other options for the category: Productboard, Canny, UserVoice and Dovetail.